"40+ tools spanning the full hiring lifecycle" is the count that one hiring and HR plugin gives on its Claude marketplace page. By that page's account, a user can stay in the AI interface while handling requisitions and offers, accessing employee and HR data, adding reviews and comments, managing jobs, and moving candidates through pipeline stages. The tools belong to the Workable MCP server, the server behind the Workable plugin, which links an AI assistant directly to Workable.